**Q: How does Claude for Manufacturing decide an ERP connector is actually up? And how does it recognize the Infor M3 tools if our server has a custom name?**

The plugin's rule is: "A connector is live only when its tools exist in this session and return." Both conditions must hold, so tools that are present but do not return do not count.

For Oracle NetSuite, the relevant tools are the NetSuite connector's tools. For Infor M3, the plugin goes by the tool names, which combine an M3 program and a transaction:

```
M3_<program>_<transaction>
M3_MNS150MI_GetUserData_CurrentUser
```

A custom server name is expected. According to the plugin's `shared/erp-connectors.md`, the server's own name differs per company, while the `M3_` tool names stay the same.